**Keeping one server's tools always at hand**

Ingrid, a data analyst, connects Claude Code to her team's reporting database through an MCP server, a program that supplies tools to Claude. She uses those tools in nearly every session and wants them ready from the start. The server also sometimes stumbled at launch and stayed disconnected.

Claude Code 2.1.121 (April 28, 2026) addressed both points. It added the `alwaysLoad` option to MCP server config: when the value is `true`, all tools from that server skip tool-search deferral and are always available. Ingrid adds this line to that server's entry:

```json
"alwaysLoad": true
```

The option is set per server and covers all of that server's tools. The same release made MCP servers that hit a transient error during startup retry automatically, up to 3 times, instead of staying disconnected.